Setting up Claude Code with Claude for Teams or Claude for Enterprise takes three steps. First, the organization subscribes to Claude for Teams or contacts sales for Claude for Enterprise. Second, it invites team members from the admin dashboard. Third, each team member installs Claude Code and logs in with their claude.ai account.